The setup for self-hosted sandboxes forwards a work item's secret through `ANTHROPIC_WORK_SECRET`. Production workers for a self-hosted Claude Managed Agents server handle that step differently. The secret, which is valid for a single session, goes into a file that nobody but the container's user can read. The worker then needs to know where that file is, and the variable that carries its path is `ANTHROPIC_WORK_SECRET_FILE`.